Warehouse staff dictate damage reports into handheld scanners, and Claude turns each one into a record. The developer reused the company's master shipment definition as the answer shape, with dozens of nested objects, although a damage report needs six fields. Staff complain of a wait before anything shows on screen, even for one-sentence reports.

The size of that definition is a likely suspect. With JSON outputs on the Claude API, the schema travels in `output_config.format`, and the API compiles it before Claude runs. For a large schema, this compile step can add latency to the request. Because the step works on the schema, trimming the dictated text does not shrink it.

The developer writes a small schema containing only the six damage fields, sends that in `output_config.format`, and maps the result onto the master record in application code.